Leaving earlier messages untouched, byte for byte, for long stretches is what keeps cache misses rare when a Claude API application trims its own history. A data-migration agent, for instance, can wait until its extraction phase ends, reduce those big tool results to one-line extracts, take one cold miss, and then change nothing until the next boundary. This is client-side pruning at natural boundaries. It works this way only on models without the preserved-thinking check; models with the check invalidate later thinking blocks after such a rewrite.